`sshHostProgramsPreinstalled`, a Claude Desktop managed setting, became more tolerant of version mismatches on third-party deployments in v19.39161.1 (2026-12-17). Where an SSH host lacked the exact versions, Claude began to use older copies from the folder that the administrator fills. Two limits applied. Claude Code could be up to ten versions older, but not older than 2.1.347. The SSH helper had to come from the December 15, 2026 release or later.